A Python SPIFFE workload can authenticate to the Claude API with a bare constructor when its federation settings come from the environment:

```python
import anthropic

client = anthropic.Anthropic()
```

Four variables carry IDs: `ANTHROPIC_FEDERATION_RULE_ID`, `ANTHROPIC_ORGANIZATION_ID`, `ANTHROPIC_SERVICE_ACCOUNT_ID`, and `ANTHROPIC_WORKSPACE_ID`. A fifth locates the JWT-SVID, the signed identity token that spiffe-helper keeps fresh at a path like `/var/run/secrets/anthropic.com/token`. Rotated tokens get picked up because the Anthropic SDK rereads that path for every exchange. The variable holding the path is `ANTHROPIC_IDENTITY_TOKEN_FILE`.